**Q: I was hoping to drive our self-hosted Claude Managed Agents server purely from `CMA_` environment variables. Do the header map and the model ID override map have one?**

Neither does. `inference.headers`, which adds request headers to every model call, and `inference.model_id_overrides`, which maps model IDs to the IDs that `bedrock`, `vertex`, or `foundry` expects, are file-only settings. They have no environment variable and no default value.

Write them in the server's YAML settings file. With Docker Compose, that is `compose.config.yaml` beside `docker-compose.yml`. On Kubernetes, it is the `server.config` value of the server Helm chart, which you edit in your values file. The file is the intended place for settings in general, while credentials never go in it: the server reads those from environment variables or from the identity that your cloud attaches to the host.